**Q: I assume I have to split my documents into pieces myself before using Citations on the Anthropic API?**

No, that step is optional. As Anthropic described it on June 23, 2025, when Citations is enabled the API processes the source documents you provide by chunking them, which means splitting them into sentences. The document types named are PDF documents and plain text files. Those chunked sentences are then passed to the model together with any context you provide and your query. Alternatively, you can supply your own chunks for the source documents instead of relying on the sentence chunking. Citations is the feature that lets Claude reference the exact passages behind its answers.